**How to review for the later quizzes in "Building with the Claude API"**

The Claude Academy course "Building with the Claude API" contains 8 quizzes. Seven of them close a teaching module, the eighth is the final assessment, and a completion badge ends the course. The first four quizzes cover API access, prompt evaluation, prompt engineering techniques and tool use. The steps below concern the quizzes that come after those.

1. Review "Features of Claude" for the quiz on features of Claude. Go back over extended thinking, image support, PDF support and citations. Revisit prompt caching, including the lesson on its rules and the lesson that shows it in action. Finish with code execution and the Files API, the last lesson before the quiz.

2. Take the quiz on Model Context Protocol, which closes the module of that name.

3. Prepare for the quiz on agents and workflows. The "Agents and workflows" module teaches parallelization workflows, chaining workflows and routing workflows in that order. It then covers agents and tools, environment inspection, and workflows versus agents.

4. Note the two modules that have no quiz of their own. One is "RAG and Agentic Search" (RAG is Retrieval Augmented Generation), and the other is "Anthropic apps - Claude Code and computer use".

5. Open the final assessment. It has its own entry after "Agents and workflows", it is labeled as a quiz, and the completion badge is listed directly after it.